**What's a sensible retry cap for plugin uploads whose scans keep erroring?**

*My script re-uploads identical files to the Plugins API on Claude Platform up to five times when `content_scan.status` is `errored`. Is five too many?*

Yes. The stopping rule depends on the outcome, not on a count you choose: if a new content scan of the same files ends `errored` with the same `reason` as before, do not upload those files again. Contact support at that point.

So record the `reason` from the first error and compare it after the new scan. Some reasons shouldn't trigger an identical upload even once. For `scan_invalid_archive`, running the scan again does not help, and the archive has to be fixed.